**Q: I read that write-spec wants a reason attached to every out-of-scope item, not just a bare list. True?**

True. The write-spec skill in Anthropic's product-management plugin (anthropics/knowledge-work-plugins) calls these items non-goals: 3-5 things the feature explicitly will not do, including adjacent capabilities that are out of scope for this version. For each one, the product requirements document (PRD) should briefly explain why it is excluded. The reasons the skill offers are not enough impact, too complex, a separate initiative, or premature. According to the skill, non-goals prevent scope creep during implementation and set expectations with stakeholders.